**I'm writing a struct for the archive response in Managed Agents. What top-level keys should I expect?**

The sample 200 response of the beta Archive Agent endpoint in the Claude API (`POST /v1/agents/{agent_id}/archive`) is an agent object with sixteen top-level fields. In alphabetical order after the ID, they are `id`, `archived_at`, `created_at`, `description`, `execution_identity`, `mcp_servers`, `metadata`, `model`, `multiagent`, `name`, `skills`, `system`, `tools`, `type`, `updated_at` and `version`.

The sample `id` is `agent_011CZkYpogX7uDKUyvBTophP`. In the same sample, `archived_at` and `multiagent` are `null`, `created_at` and `updated_at` are timestamps such as `2026-03-15T10:00:00Z`, and `version` is the number `1`. The object's type in the API is `BetaManagedAgentsAgent`.